Sales teams that want Claude to handle a complete business-to-business (B2B) workflow can use pre-built skills that link several ZoomInfo tools in a chain. The underlying tasks are searching for companies and contacts, enriching leads, finding lookalikes, and obtaining contact recommendations ranked by AI. These skills and capabilities come from the ZoomInfo plugin, which is listed in the Claude plugin marketplace on claude.com.